A substitute model can decline a request just as the originally requested model did. The Claude API's beta Messages API handles this by moving through a list in sequence: a decline from the first substitute leads to the second, and the pattern continues from there. A caller controls that sequence through the position of each `BetaFallbackParam` entry in the `fallbacks` array of the `/v1/messages` request.